**Q: We keep pasting from the same unconnected tool. My understanding is that asking an admin to connect it should wait for a quiet moment, not happen mid-outage. Is that how claude-tag-oncall handles it?**

Yes. The claude-tag-oncall README says that when a tool the team keeps needing has no agent connector (an admin-configured credential Claude holds), the durable fix is a workspace admin adding that connector for Claude. The ask belongs in `oncall-init`, the setup skill run in the team's standing monitoring channel, while nobody is under pressure, and never in the middle of an incident. The gap still gets named during an incident: in an incident channel, the `incident-init` skill says which data it is missing and how someone present can paste it.